**Q: I count a workflow thread as finished once it goes `idle`, and as successful once it terminates. My totals look off. What did I get wrong?**

**A:** Both rules are mistaken. In Claude Managed Agents (beta), a dynamic workflow run's thread whose status is `idle` can still continue, so idleness doesn't mean it is finished. The signal that the thread is done is its `session.thread_status_terminated` event on the primary stream.

Termination isn't evidence of success either. The event says the thread is done, not whether it returned a result, and no event records a thread's result to the workflow. Count terminated threads as done and nothing more. For the outcome of the run as a whole, read `result` on `workflow_run.status_ended`.